Making the `main` branch of `https://github.com/owner/repo` available at `/workspace/repo` is handled at session creation in Claude Managed Agents. The Python call `client.beta.sessions.create` takes a `resources` list, and the entry for this job has the type `github_repository`. Access is granted through `authorization_token`, read here with `os.environ["GITHUB_TOKEN"]`, while `checkout` with `"type": "branch"` picks the branch. The `agent` and `environment` objects were created beforehand.

```python
import os

session = client.beta.sessions.create(
    agent={"type": "agent", "id": agent.id, "version": agent.version},
    environment_id=environment.id,
    async_tools={"type": "enabled"},
    resources=[{
        "type": "github_repository",
        "url": "https://github.com/owner/repo",
        "mount_path": "/workspace/repo",
        "authorization_token": os.environ["GITHUB_TOKEN"],
        "checkout": {"type": "branch", "name": "main"},
    }],
)
```